Next week a campground's reservation agent opens to the public. Its Python loop came from a prototype: run tools when Claude asks for them, and otherwise show the camper whatever came back. It is wrapped in `while True:` with no upper bound.

Two additions are needed before production on the Claude API. First, `stop_reason`, the field that tells why a response ended, has values besides `tool_use`, such as `max_tokens`. The prototype treats all of them as a finished answer, so the others need handling. Second, the number of requests in one turn needs a limit.

```python
for _ in range(MAX_REQUESTS):
    response = client.messages.create(
        model="claude-opus-5-6",
        max_tokens=16000,
        thinking={"type": "adaptive", "display": "summarized"},
        tools=[get_record],
        messages=messages,
    )
    messages.append({"role": "assistant", "content": response.content})
    if response.stop_reason == "max_tokens":
        raise RuntimeError("Response stopped at max_tokens")
    if response.stop_reason != "tool_use":
        break
    # run the tools and append their results
```

`MAX_REQUESTS` is the developer's own constant, and `get_record` is the tool definition.